Before a stakeholder meeting, project manager Dmitri drops a link into Slack and writes "@Claude look at this." He gets back a broad report, when all he needed was the project status posted where the team could read it.

Claude Tag, used by tagging Claude in from Slack, works best when a task names the outcome instead of the activity. "Look at this" has no end state that Claude can verify, so it invites an open-ended report. A request that states the result does have one:

```text
@Claude post the project status and tag me when it's up
```

Dmitri should put the verifiable outcome in the first sentence of the task, say what he wants done, and let Claude work out the steps for getting there.